Remote assist is a feature covered by the cobrowse-sdk skill in the Zoom plugin for Claude, a partner-built plugin kept in the anthropics/knowledge-work-plugins GitHub repository. The skill's Remote Assist example page, `examples/remote-assist.md`, states that remote assist allows approved agent interactions during active sessions, and it gives scrolling as its example of such an interaction. Two conditions are part of that description: the interactions are approved ones, and they take place while a session is active.